Pre-warming is a way to fill Claude's prompt cache ahead of time and reduce latency. The developer sends a request with an explicit cache breakpoint and this setting:

```
max_tokens: 0
```

Such a request processes the prompt and writes it to the cache without generating anything. Anthropic notes that if it is run at session start, for example while a user is typing, the first real request hits a warm cache.